Makebox is the connector included with SEO Optimize Listing for Etsy, a plugin in the Claude marketplace that optimizes Etsy listings for search. The plugin's marketplace page shows Makebox among the included items and gives the address that it connects to as mcp.makebox.ai.